**Google Analytics Skills by PaidSync.ai: What the Plugin Contains**

Google Analytics Skills by PaidSync.ai is a plugin listed in the Claude marketplace. It provides a set of skills for Google Analytics 4, usually shortened to GA4. The work it covers falls into six areas: auditing a GA4 property, checking key events, diagnosing a drop in traffic, judging the quality of paid traffic, writing a recap of results, and fixing tracking. The tracking fixes named in the plugin's summary concern key events, custom dimensions, data retention and the Google Ads link.

Each of those areas has its own skill, so the plugin holds six in total:

- `ga4-key-events-check`
- `ga4-paid-traffic-quality`
- `ga4-property-audit`
- `ga4-results-recap`
- `ga4-tracking-fix`
- `ga4-traffic-drop-diagnosis`

Alongside the skills, the plugin bundles one connector. It appears under the name Paidsync in the list of included components, and it connects to `mcp.paidsync.ai`.

That connector is one of two ways to give the skills data. A user can work from GA4 exports, or can work live through the bundled PaidSync connector. The plugin's marketplace listing also describes how changes are handled: it says that the skills ask for the user's approval before making any change.

Taken together, the package is one connector and six GA4 skills. All six skill names begin with the prefix `ga4-`, and the remainder of each name states its job, such as `property-audit` for the audit skill and `tracking-fix` for the skill that makes tracking fixes.